The IT coordinator at a community college wants an assistant in staff meetings that announces itself, reacts when someone types an instruction, and keeps track of who comes and goes.

Two controllers (objects that each expose one meeting feature) cover this in the advanced bot example of the Zoom plugin's Windows Meeting SDK guide. The plugin is partner-built and sits in Anthropic's knowledge-work-plugins repository.

```cpp
IMeetingChatController* chatCtrl = meetingService->GetMeetingChatController();
chatCtrl->SetEvent(new ChatCommandListener());
chatCtrl->SendChatTo(L"everyone", L"Bot is ready!");

IMeetingParticipantsController* participantsCtrl = meetingService->GetMeetingParticipantsController();
participantsCtrl->SetEvent(new ParticipantsEventListener());
```

The bot responds to chat commands through the listener it registers on `IMeetingChatController` with `SetEvent()`; the SDK calls that listener's methods when events occur. `SendChatTo()` posts the "Bot is ready!" message to everyone. A second listener, registered on `IMeetingParticipantsController`, tracks who joins or leaves the meeting.